`CLAUDE_CODE_BG_TASKS_REPORT_RUNNING` set to `0` makes a non-interactive Claude Code session report an idle status to its host at every turn end, even while background work is still running. The value opts out of the default, in which live background work such as a background agent or workflow run keeps the status at running. The `0` opt-out requires Claude Code v2.1.269 or later.

```bash
export CLAUDE_CODE_BG_TASKS_REPORT_RUNNING=0
```